**Compliance Access Key scopes: full list?**

*What permissions can I pick when creating a key for Claude's Compliance API?*

There are four scopes to choose from when you create a Compliance Access Key in claude.ai, and a key carries one or more of them:

- `read:compliance_activities` reads the Activity Feed.
- `read:compliance_user_data` reads user content and user information, such as chats, files, projects and group members.
- `delete:compliance_user_data` deletes user chats, files, projects and code artifacts.
- `read:compliance_org_data` reads organization-level information, such as metadata and effective settings.

Three of the scopes are read permissions and one is a delete permission. Reading user data and deleting it are separate scopes, so a key can have the first without the second.